**Federated agent access** in Claude Tag keeps gateway addresses and authorization server addresses separate. A single address can't serve as a gateway and also as an authorization server's token endpoint or audience. The reason is replay: a token sent to the gateway could be replayed to the authorization server as a grant. Both the **Connect a gateway** dialog and the **Connect an authorization server** dialog refuse an address that the other kind of connection already holds.